The campaign-plan skill in Anthropic's Marketing plugin tells Claude to collect inputs from the user before writing a campaign brief, and to ask before proceeding when they are not provided. These inputs are the campaign goal (for example driving signups, increasing awareness, launching a product, generating leads, or re-engaging churned users), the target audience, and the timeline, meaning campaign duration and any fixed dates. Additional context is optional and can include the product or service, key differentiators, previous campaign performance, brand guidelines, and geographic focus.